A legal operations engineer uses Claude Code and has been asked to set up contract review for two attorneys. The Claude for Legal repository (anthropics/claude-for-legal) is a plugin marketplace, so setup means adding it, installing plugins, restarting, and running each plugin's setup interview:

```bash
/plugin marketplace add <path-to-this-repo>
/plugin install commercial-legal@claude-for-legal
# restart Claude Code, then:
/commercial-legal:cold-start-interview
```

The marketplace argument is either the repository's absolute path or a GitHub URL. He installs only the plugins that match the practice, for example `privacy-legal@claude-for-legal` or `corporate-legal@claude-for-legal`, and after the restart runs the matching cold-start interview for each one he installed. When he later wants newer versions of the plugins, the command is `/plugin update`.